**Q: I figured tres-report-analyzer only totals up cost basis and ignores individual lots. True?**

No, it examines lots too. For the TRES cost basis reports (Cost Basis Stack, Cost Basis Inventory and Cost Basis Roll Forward), the tres-report-analyzer skill in the TRES Finance plugin for Claude Code looks at total cost basis and unrealized gains, and then goes to the lot level. It picks out the lots with the largest unrealized losses as tax-loss harvesting candidates, and it checks the age of lots to see whether any are very old. Impairment amounts are also reviewed, if applicable.